A bike-share operator has three programs that call the Claude API: a repair-ticket classifier, a rider-email responder and a weekly report writer. Each is registered as its own Okta service app. The developer plans a single broad access rule to cover all three and save setup time.

With Okta and Workload Identity Federation, the recommended layout is a separate federation rule for each service app. A federation rule specifies which Okta JWTs Anthropic exchanges for a short-lived access token. Apps on one Okta authorization server share an issuer, so a rule that omits `subject_prefix` matches every app there, including ones that other teams register.

He creates three rules instead. Each sets `subject_prefix` to one app's full Client ID with no trailing `*` and sets `audience` to `https://api.anthropic.com`. In the Python SDK, each program passes its own rule's ID as `federation_rule_id` to `WorkloadIdentityCredentials`.